**Just wrote a CLAUDE.md. How can I tell Claude Code actually picked it up?**

Open a new Claude Code session and run this command:

```
/context all
```

Look in the output for the list under **Memory files** and check that your file appears there. Use a new session for the check, because Claude reads CLAUDE.md files, the markdown instructions you write for it, at the start of a session. If a project file is missing from the list, confirm that it is stored in one of the two project locations, `./CLAUDE.md` or `./.claude/CLAUDE.md`.